**Adaptive thinking on current Claude models**

Adaptive thinking is the form that thinking takes on current Claude models such as Claude Opus 5 and Claude Sonnet 5, and it is on by default. Claude decides how much reasoning each request needs, so the developer has no token budget to manage. With adaptive thinking on, simple questions often come back quickly, while harder ones get more reasoning time. The Claude 4.5 models (Claude Haiku 4.5, Claude Sonnet 4.5 and Claude Opus 4.5) and earlier models do not support it.